# Troubleshooting: an authorization server rejects a URL `client_id`

**Applies to:** Model Context Protocol (MCP) clients that identify themselves with a Client ID Metadata Document, a JSON file hosted at the HTTPS URL given as `client_id`. The rules come from SEP-991 (created 2025-07-07), which is Final and historical; the current specification takes precedence.

**Symptom:** authorization does not complete. In the proposal's flow, a validation failure produces `error=invalid_client` or `invalid_request`.

**Check 1: server support.** Read the server's OAuth metadata and look for `client_id_metadata_document_supported: true`, which is how support is advertised. Where the mechanism is unavailable, the client can fall back to Dynamic Client Registration (DCR, just-in-time registration at a register endpoint) or to manual pre-registration.

**Check 2: the identifier inside the file.** A server that meets a URL-formatted `client_id` SHOULD fetch the document and MUST confirm that it contains a matching `client_id`. Suppose the file sits at `https://app.example.com/oauth/metadata.json` while its `client_id` field reads `https://app.example.com/oauth/client-metadata.json`. The two differ, so validation fails.

**Check 3: the redirect URI.** Servers MUST validate redirect URIs against the document. `http://127.0.0.1:3000/callback` and `http://localhost:3000/callback` appear as separate entries in the proposal's example, so list each address the client uses in `redirect_uris`.

**Check 4: a cached copy.** Servers SHOULD cache metadata while respecting HTTP headers, with 24 hours as the recommended maximum. If the document was edited recently, the server may still be validating against the earlier version. Review the cache headers sent with the file.